**Reading, writing and editing memory files: which command did what**

Three kinds of work happened in `/memories`, the persistent notes directory, during the Claude Cookbook session of March 20, 2026 that combined clearing, compaction and the Claude API memory tool. To inspect the directory and later reread a notes file, the research agent called `view`. To write `batch1_notes.md`, `batch2_notes.md` and `comparative_summary.md` as new files, it called `create`. Near the end, when the existing comparative summary needed an update, it called `str_replace` on `comparative_summary.md`.